Preserving a multiagent setting during an update in Claude Managed Agents (beta) means saying nothing about it: leave the key out and its stored value survives. Restoring defaults means sending `null`, which resets that key and everything nested under it. Lists of predefined agents need more care, because the list in the request overwrites the stored one, so entries that should stay must be sent again in `predefined_agents`. All of this describes how `agents.update()` merges a `multiagent_20261001` block into an agent that already has that type.